"Just approve whatever it asks, so the job stops hanging," suggests a teammate at a veterinary supplies wholesaler. Their weekend price-update job runs on Claude Managed Agents (beta) with dynamic workflows, the feature that lets the agent start workflow runs over many items. It stalls whenever a tool call pauses for confirmation, and nobody is at a desk to respond.

Blanket approval is the wrong fix. A call whose `evaluated_permission` is `ask` is waiting on a decision, because its tool is under `always_ask` or under `auto` with no determination. A branch that allows every such call turns `always_ask` into always allow.

The client does need a branch that answers each `agent.tool_use`, `agent.mcp_tool_use` or `agent.custom_tool_use` event marked `ask`, since unanswered calls wait indefinitely. When the client runs unattended, as this weekend job does, the answer to send is a denial.